# Migration checklist: moving a file-based subagent into Claude Agent SDK code

The Claude Agent SDK accepts subagents (separate agent instances for focused subtasks) as markdown files in `.claude/agents/` directories, as an alternative to defining them through the `agents` option of `query()`. This checklist covers rewriting a file-based `test-runner` as a TypeScript `AgentDefinition`.

- [ ] **Check the name.** If the code and a markdown file both define `test-runner`, the programmatic definition takes precedence.
- [ ] **Make the prompt self-contained.** A subagent that isn't a fork (a fork inherits the parent conversation) gets neither the parent's system prompt nor the parent's full conversation history.
- [ ] **Declare the skills to preload.** Preloaded skill content does not pass to a non-fork subagent unless the names appear in `AgentDefinition.skills`. Listed skills enter the agent's context at startup.
- [ ] **Order a long skill list with care.** No more than the first 32 distinct names get preloaded. Skills that aren't listed can still be invoked through the Skill tool.
- [ ] **Decide on waiting.** To have Claude wait for the results, ask in the prompt, as in "run the test-runner agent and wait for it". To keep an agent as a non-blocking background task, set `background` to `true` in its definition.

The configuration below asks for a wait on one agent and keeps a second one in the background.

```typescript
const prompt = "run the test-runner agent and wait for it";

const agents = {
  "test-runner": {
    description: "Runs and analyzes test suites.",
    prompt: "You run tests and explain failures.",
    tools: ["Bash", "Read", "Grep"],
    skills: ["test-conventions"]
  },
  "style-checker": {
    description: "Checks code style.",
    prompt: "You report style problems.",
    background: true
  }
};
```